# Troubleshooting proxies in Claude Code self-hosted environments

These entries concern Claude Code self-hosted environments, a public beta on Team and Enterprise plans that is off by default. In such an environment, programs called runners execute cloud sessions on your own hosts.

## A runner claims the session, but Claude never answers the first message

Your proxy may be the cause. Session streaming relies on server-sent events over HTTPS, which means long-lived responses, and a proxy in the path must not buffer them. Look at how the proxy handles responses that stay open, and confirm that buffering is off.

## The runner uses the corporate proxy, but the orchestrator doesn't

Check where the variables were set. The runner and the optional autoscaling orchestrator each honor proxy and mTLS environment variables, `HTTPS_PROXY` and `NO_PROXY` among them, and the variables belong in each process's environment. Sessions inherit the values from their runner. The variables cover control-plane calls, the orchestrator's SCM connector WebSocket, and the built-in clone for HTTPS remotes.

## Connections to the Agent Proxy bypass `HTTPS_PROXY`

This is the expected behavior. The self-hosted Agent Proxy is a proxy you run in your network to add saved credentials to sessions' requests; it is in public beta and needs Claude Tag. It is a separate component from your corporate egress proxy. The runner and its sessions connect to the Agent Proxy directly and disregard `HTTPS_PROXY` for that connection, so changing the variable doesn't reroute it. Confirm instead that runner hosts can reach the Agent Proxy directly.